The model generation decides which version string to provide when giving Claude file viewing and editing abilities. An application running on Claude 4 or any later model needs the version dated 20250728, shown here in Python:

```python
text_editor = "text_editor_20250728"
```

An application on a Claude model that predates Claude 4 instead needs `text_editor_20250124`. Both strings identify versions of the Text Editor Tool, and setting the tool up requires the one that corresponds to the model in use.